**Refreshing commands, agents and MCP status by reloading plugins**

A host application on the Claude Agent SDK for TypeScript may need to load its plugins again and get back an up-to-date view of commands, agents and MCP (Model Context Protocol) server status. One method does both the reload and the refresh. It shipped in release 0.2.85 and is named `reloadPlugins()`.